**A 404 when setting a Slack channel up for Claude Tag**

Status 404 is what the Claude beta API returns when a Slack channel does not pass the confirmation that precedes Claude Tag setup. An archived channel fails it, as does one outside the workspace or one that Claude's Slack app cannot see. The app makes this confirmation with Slack itself, before the channel is set up. The endpoint in question is Set Up Slack Channel:

```
POST /v1/organizations/claude_tag/slack_channels
```